**How do I get the claude-desktop-buddy firmware onto my stick? It already has something else flashed on it.**

Install PlatformIO Core first. The normal command for flashing claude-desktop-buddy, Anthropic's example ESP32 desk pet for the Claude desktop apps, is:

```bash
pio run -t upload
```

Since your device was flashed before, wipe it first and then upload:

```bash
pio run -t erase && pio run -t upload
```

After the firmware is running, you can also wipe everything from the device itself. The path is hold A → settings → reset → factory reset → tap twice, where A is the button on the front of the stick.